# Code review: a marketplace validation script using the Anthropic Python SDK

The script below checks a public GitHub plugin marketplace through the Plugins API, which is limited to Claude Enterprise organizations and needs an Enterprise Admin API key with `read:plugins` or `write:plugins` for this call.

```python
client = anthropic.Anthropic()

report = client.organization.plugin_marketplaces.validate_repository(
    repository_url="https://github.com/example-org/claude-plugins/tree/main",
    ref="",
)
print("validation passed")
```

**The URL is a branch page.** Only the form `https://github.com/{owner}/{repo}` is accepted, optionally with `.git`, so `/tree/main` produces `400`. So would a missing URL, embedded credentials, more than 2,048 characters, a different host, a port besides 443 or 80, an extra field, or a body that isn't a JSON object.

**An empty `ref` is invalid.** Omit it or name the branch. A `ref` also draws `400` if it runs past 255 characters, includes `..`, or strays outside ASCII letters, digits, `.`, `_`, `-`, `+` and `/`.

**A returned report isn't a pass.** A typo that yields a well-formed but nonexistent branch name succeeds with `valid: false`, and `manifest_error` explains that the branch was not found.

```python
report = client.organization.plugin_marketplaces.validate_repository(
    repository_url="https://github.com/example-org/claude-plugins",
    ref="main",
)
if not report.valid:
    print(report.manifest_error_code, report.manifest_error)
    print(report.plugin_errors)
print(report.plugin_warnings)
```

**Notes for follow-up logic.** Branch on the stable codes: `manifest_error_code` when nothing was validated, and `error_code` on each plugin error and each warning. Print `error` as well, because a plugin with several problems exposes only the first code while `error` joins every message. Don't fail on unknown codes, since new ones might appear. An unknown `manifest_error_code` means the content couldn't be validated, an unknown code in `plugin_errors` means that plugin would be skipped, and an unknown warning code means validation saw no reason to skip it.